Restarting the container seems like the obvious way to load a new credential, but a developer at a courier cooperative would rather test it while the running connection for the parcel assistant stays up.

A Claude Enterprise MCP tunnel on Docker Compose handles this with a second tunnel client. Once the new connect token is stored in `data/connect-token`, these commands run in the deployment directory:

```bash
OLD=$(docker compose ps -aq tunnel-client)
docker compose up -d --no-deps --no-recreate --scale tunnel-client=2 tunnel-client
NEW=$(docker compose ps -aq tunnel-client | grep -v "$OLD")
```

The first line saves the existing container's ID in `OLD`. The second scales `tunnel-client` to two, and the added client reads the new token. The third saves the added container's ID in `NEW`.

The tunnel must be below its tunnel client limit for this to work. The developer stays in the same shell, because the step that stops the old client uses both variables.